**How do I run the vendor status check in Anthropic's legal plugin, and what happens if I forget the name?**

The vendor-check skill in Anthropic's Legal Productivity Plugin is invoked as a slash command with the vendor's name as its argument:

```
/vendor-check [vendor name]
```

Replace the bracketed placeholder with the vendor you want, for example `/vendor-check AWS`. The skill's frontmatter carries the same hint, `argument-hint: "[vendor name]"`. Leaving the name off is handled too: when no vendor name is provided, the skill tells Claude to prompt you to specify which vendor to check. Once it has a name, the skill checks existing agreements with that vendor across all connected systems.